An `organization` grant, in the `anthropic_rbac_role_permissions` data source of the Anthropic Terraform provider (public beta), is a permission whose resource is the organization. Its `action` takes one of three forms. It can be a product-feature entitlement, for example `chat`. It can be an admin-panel permission entitlement, matching `permission_*`. It can also be a blanket capability-access mode, either `capability_access_all` or `capability_access_all_ga`.